The Claude Science desktop app, Anthropic's standalone application for Claude Science, has closed, and Claude Science is now part of Claude. Access to the standalone app ended on December 16, 2026, or on January 8, 2027 for Enterprise. Anthropic no longer offers the app for download, which limits mobile device management (MDM) and other endpoint tools to pushing copies that the organization already holds. Saved work isn't deleted when access ends, and members can add it to Claude at claude.ai/move-claude-science.